**1000 output tokens can't hold a 10000-token thinking budget**

A pair of numbers such as 10000 for thinking and 1000 for output fails on Claude Opus 4.6, and on the models that came before it, because the thinking allowance is the larger of the two. Swapping the 1000 for 16000 repairs the request with the allowance untouched:

```
thinking: budget_tokens=10000, max_tokens=16000
```

This is a common mistake with extended thinking on those older models. The Claude API fields involved are `budget_tokens` for the thinking allowance and `max_tokens` for the output limit, and the first has to stay below the second.